**Q: I figured a RAG lesson would only mean embeddings. Does the Claude Academy course for Vertex AI cover anything else on retrieval?**

Embeddings are one lesson among several. The "Retrieval Augmented Generation" (RAG) module of the Claude Academy course "Claude with Google Cloud's Vertex AI" begins with an introduction, text chunking strategies and text embeddings. It then presents the full RAG flow and follows with a lesson on implementing that flow. The remaining lessons are BM25 lexical search, a multi-index RAG pipeline, reranking results and contextual retrieval. If you want lexical search or reranking, this module includes both, and it ends with a quiz on Retrieval Augmented Generation.